Claude Science's viewers for proteins, molecules and sequences open files that Claude provides in a chat. A user with Claude Science added asks Claude for a structure, a molecule, an alignment or a genome file, then selects the result on a computer to explore it. A sample request reads: "Get the structure of human hemoglobin as a PDB file."